# Briefing: The Limits Keel Sets on Its Claude Plugin

Keel is a Claude marketplace plugin for building and backtesting strategies for Hyperliquid crypto perpetual futures (perps). Its listing draws three boundaries, covering money, visibility and advice.

**Money.** Keel's listing says: "Claude can't move money, place orders, or run a strategy with real capital." Starting and stopping strategies is done by the user in the Keel web app. Within Claude, a user can see how the strategies they run in Keel are doing. The tool list includes `keel_live_monitor` and `keel_open_in_app`.

**Visibility.** Everything a user creates stays in that user's Keel workspace, according to Keel, and nothing is public unless the user shares it. A result can be shared by link, and the plugin's tools include `keel_share_create`.

**Advice.** Keel describes its role as measuring the strategies that a user designs. It gives no investment advice and no recommendations. It also warns that the results of a backtest, a test of a strategy against historical data, do not predict future returns. A user can start from a verified strategy in the Keel library, and the plugin lists three library tools, `keel_library_list`, `keel_library_get` and `keel_library_fork`. Keel's statement that it offers no recommendations makes no exception for the library.

Under these terms the user designs the strategy, decides whether anything is shared, and controls when a strategy runs with real capital.